A podcast-production tool splits long transcripts into pieces before sending them to Claude. The sizes come from a spreadsheet that one engineer updates by hand whenever a model is added. Adding Claude Fable 5.2 (`claude-fable-5-2`) means another row typed in from a web page, with the usual risk of a slip.

The Models API removes the hand-copying. It lets code query the limits and capabilities of Claude Fable 5.2 programmatically, so the tool can ask for them instead of reading a spreadsheet. The published figures for this model are a context window of 1M tokens and a maximum output of 128K tokens on the synchronous Messages API. The engineer can have the tool look up the model's limits and capabilities through the Models API and base its splitting logic on what comes back.